A startup founder is about to sign a short mutual confidentiality agreement with a larger partner and wonders whether anything besides secrecy could be tucked inside it.

According to the scope check in the nda-review skill of Anthropic's `commercial-legal` plugin, a lot can be. The skill says mutual commercial non-disclosure agreements can hide standstills, licensing grants, exclusivity, non-solicits, non-competes, IP assignments, rights of first refusal (ROFR), most-favored-nation (MFN) clauses, and arbitration or jurisdiction clauses that govern far more than confidentiality disputes.

For that reason the skill tells Claude to check, before reviewing NDA-specific provisions, whether the document is doing more than its name suggests. An NDA that contains obligations beyond confidentiality is automatically rated YELLOW and routed for attorney review.